**The file-deleting call that arrived just before a decline**

An agent built on the Claude API receives a well-formed call to its cleanup tool, which would delete several files. Executing it on sight is a mistake, because a safety classifier can decline the response after the call has been written out in full. When that happens the call must not be executed, however complete it looks. The sign is in `stop_reason`: it holds `"refusal"` in place of `"tool_use"`, even though the `tool_use` block remains in the response.